**Q: My code crashed reading the agent ID on a workflow run's thread. Doesn't every agent have an `id` and a `version`?**

**A:** Inline agents don't. In Claude Managed Agents (beta), a dynamic workflow can define an agent itself, which is called an inline agent. On that agent's thread, the `agent` object has `type: "inline"` and has no `id`, `version` or `multiagent` field.

It does show the `name`, `description` and `system` that the workflow gave the agent, and its other fields show what the agent runs with. Test for the inline type before reading an ID, and use the name for display. In Python, with the thread as a dict:

```python
agent = thread["agent"]
if agent.get("type") == "inline":
    label = agent["name"]
```